`localhost` and `127.0.0.1` are different entries

Ravi, a junior administrator at a retailer, typed `localhost` into the redirect URI when registering the OAuth client for Claude Desktop on 3P's Workforce Identity sign-in to Google Cloud's Agent Platform (formerly Vertex AI). He assumed both names for the local machine were equivalent.

He should register `127.0.0.1` instead. The app uses `127.0.0.1` by default, and most identity providers (IdPs) do not treat the two as interchangeable.

There is one exception. If the retailer's IdP accepts only `localhost` in a registered redirect URI, Ravi sets the `redirectHost` field of `inferenceVertexWorkforceOidc` to `localhost` and registers:

```
http://localhost/callback
```

If he also fixes the port with the `redirectPort` field of the same key, the URI to register includes that port:

```
http://localhost:<port>/callback
```